The Meta, Google and LinkedIn ad libraries hold running ads that show what a brand's rivals are advertising. Finding those rivals and reading their ads across all three libraries are two of the listed capabilities of the Hermoso Ad Research plugin for Claude. It needs a Hermoso account (free to start) and is read-only.